# Writing a Manual Retry Policy for Refusals That Fallback Leaves Standing

Some refusals reach your application even with server-side fallback enabled. This Claude API beta (header `server-side-fallback-2026-07-01`) normally retries a refused request on another model, but your code needs a policy for the exceptions.

An open tool call is one exception. A fallback model can use tools just as the requested model does, yet a streamed refusal is returned unretried while a client, server or MCP tool-use block is still open. That block's input may be truncated. The refusal can still hold a token for a retry of your own. Without streaming and without a schema, the API does retry here.

Schemas add two more exceptions, in streaming and non-streaming mode alike. They concern structured outputs and strict tool use when the requested or a fallback model is later than Claude 5.5.

First, the API may be unable to enforce your schema on the fallback model even though the requested model accepts it. A keyword that isn't part of JSON Schema can cause this, and so can exceeding that model's schema limits, which are stricter on Claude 5.5 and earlier models. No up-front rejection warns you.

Second, the refusal may follow output that didn't match the schema. A mismatched tool call leaves no fallback credit token on the refusal. Mismatched JSON output leaves open the chance of a 400 error when you redeem the token. This plain Python function encodes the response to that error:

```python
def after_token_400(server_tool_ran: bool) -> str:
    if server_tool_ran:
        return "return the error to the caller"
    return "resend the request without the token"
```

The first branch avoids a retry because retrying runs the server tool again and bills it again.